A shopper in Canada who has bought from J.Crew for years asks two things: whether the brand's online outfit helper will reach her country, and whether it will ever take her earlier orders into account. The helper is Style Advisor, J.Crew's AI stylist built with Claude. At its launch on November 12, 2026, it was available in the U.S. J.Crew planned, over time, to bring it to more markets and product lines, without naming which ones. It also planned to make Style Advisor more personal by tailoring suggestions to each customer's preferences and past purchases. Both were plans as of the launch date and not features of the launch version.